**Questions and Answers: CyberAgent, MG-DX and Delegating to AI**

**Did CyberAgent order its engineers to adopt AI agents?**
No, according to the description of the company's Code with Claude session. That description states that CyberAgent has spread AI agents, including Claude Code, across the organization while avoiding top-down mandates. It describes the result as "preserving a culture where engineers choose for themselves."

**Who presents CyberAgent's session at Code with Claude?**
The tech lead of MG-DX gives the talk.

**What happened to the development process?**
It was redesigned. The MG-DX tech lead explains how they rebuilt the way they develop software so that AI is treated as a default assumption of the process.

**Which shift does the session describe?**
The session frames the change as a move between two stages, which its description calls "using AI" and "delegating to AI." To get from the first stage to the second, they built an agent and workflow architecture, and the speaker shares that architecture with the audience.

**Does the talk deal with measurement as well as design?**
Yes. Alongside the redesigned process and the agent and workflow architecture, the MG-DX tech lead covers how those changes appear in the metrics.

**Is Claude Code the only tool in the adoption story?**
The session description speaks of AI agents in the plural and names Claude Code as one that is included among those CyberAgent has adopted.